Inside a birdwatching log's codebase sits a hand-kept list of "models that can enforce function arguments." Before every request, the app checks the list and falls back to its own type coercion for `record_sighting` when the chosen Claude model is missing from it.

The list can go. Strict tool use, which makes tool inputs follow the JSON Schema when a tool has `strict: true`, is available for all models on the Messages API. The app can set the flag whether it calls `claude-haiku-5-5`, `claude-sonnet-5-6` or `claude-opus-5-6`. Availability on every model does not remove the stop reason check: type-safe parameters are guaranteed when the stop reason is `tool_use`. On models later than Claude 5.5, a response can in rare cases stop with `schema_enforcement_failed`, and the app should discard it without running its calls.